A JSON object with an array of `Activity` records under `data`, next to `has_more`, `first_id`, and `last_id`, is what an organization receives when it reads its Claude activity events programmatically. The request that produces it is `GET /v1/compliance/activities`, the Activity Feed of the Compliance API. The key used must carry the `read:compliance_activities` scope, and any key with that scope qualifies. To get just the newest event, append `?limit=1`, giving the URL `https://api.anthropic.com/v1/compliance/activities?limit=1`.